**Just started with the PHP SDK for Claude Managed Agents. I see `event_start` and then a run of `event_delta`. What does each one tell me, and why no dot in the names?**

These are preview events, sent on streams that opt in with `eventDeltas` (the PHP spelling of `event_deltas`). `event_start` says a previewed event has begun generating and gives that upcoming event's `type` and `id` (`Type` and `ID` in C# and Go). Each `event_delta` brings incremental content and identifies its event through `event_id`, which PHP exposes as `eventID`, Java as `eventId`, and C# and Go as `EventID`.

As for the names: persisted event types in the Managed Agents beta follow `{domain}.{action}`, like `agent.message`. These two are the exception, and they are stream-only and never persisted.